A developer whose Claude API application uses batches, threads, compaction, or Managed Agents may need to know how a declined request appears in each of those features. Code that reads such a response also depends on knowing which fields a refusal carries and at what point it arrives. Anthropic answers all of these questions in one place, the Claude Platform reference page titled Refusal responses, which is part of the documentation on refusals and fallback.